**How do I track a workflow run's progress? Is there a webhook?**

*I'd also like to watch the calls my agent makes when it kicks one off.*

There are no webhooks for these events. In Claude Managed Agents (beta), you follow a dynamic workflow run through its `workflow_run.*` events, such as `workflow_run.created`, `workflow_run.phase_started` and `workflow_run.status_ended`. They appear on the stream of the session's primary thread, and listing the session's events returns them too. That gives you two ways to read progress: consume the stream or list the events.

Your second wish isn't covered. When following a run, your client doesn't see the workflow itself or the agent's calls that start and manage runs, so build your progress display on the events.